**Finished importing memory into Claude ten minutes ago and nothing looks different. Broken?**

Probably not. If you're on Claude's legacy memory experience, your updated memory appears within 24 hours after the import is complete, so ten minutes is well inside the window. You're on the legacy experience if Memory sits under Settings > Capabilities, or if the updated Settings layout shows "Generate memory from chat history." On the new memory experience, the updated memory shows up shortly after the import. If items are still missing after a day, note that imports are experimental and Claude may not always incorporate imported memories, and that personal details unrelated to work may not be retained.